# Test plan: five credential checks for an Anthropic C# SDK v13 upgrade

These checks cover how version 13 of the `Anthropic` C# package, which uses Claude API version `2026-10-21`, picks its credential. The credential is one of `ApiKey`, `AuthToken` or `ClientOptions.Credentials`.

**1. Two credentials.** Run this line and expect an `ArgumentException`:

```csharp
AnthropicClient client = new() { ApiKey = apiKey, AuthToken = token };
```

Then take `ClientOptions` that you built yourself with a key, set `ApiKey` to `null`, and set `AuthToken`. No exception should follow, since `null` isn't counted.

**2. Explicit credential, busy environment.** Export `ANTHROPIC_API_KEY` and build a client with only `AuthToken`. The token is used, and neither credential variables nor profiles on disk are read. Also assert that `AnthropicCredentials.Resolve(profile: "name")` returns that profile's credentials while the variable is exported.

**3. Missing profile.** Pass no credential and point `ANTHROPIC_PROFILE` at a profile that doesn't exist. Construction succeeds and the first request throws, because the lookup waits until the client is first used. Setting `ANTHROPIC_API_KEY` or `ANTHROPIC_AUTH_TOKEN` to an empty string shouldn't alter the result, as empty means unset.

**4. Copies.** Call `WithOptions` on a key-based client with a modifier that sets `AuthToken = token` and leaves out `ApiKey = null`. The token replaces the key. Next, return new `ClientOptions` with no credential, and confirm that the copy keeps the credential, `BaseUrl` and `ExtraHeaders`.

**5. Cloud platform clients.** The Bedrock, Bedrock Mantle, Foundry, Google Cloud and AWS clients and `AnthropicVertexClient` settle their authentication at build time. In the releases that depend on v13, an `ApiKey` or `AuthToken` set through `WithOptions` is ignored, so assert that the original credential is still in use. A different key for `AnthropicAwsClient` needs a new client with `ApiKey` in `AwsClientOptions`.